A developer exploring the demo storefronts and portals of Claude Commerce Agents will come across brands, products and people, and none of them is real. Every company, brand, product and person in the anthropics/commerce-agents repository was invented. Only one company exists in that fictional setting, and its name is ACME.